**Slashes, Unicode and stray newlines after migration**

Forward slashes and Unicode characters in tool arguments may be escaped in a new way once an application moves from Claude Opus 4.5 or 4.1 to Claude Opus 5.6. For a move from Claude Opus 4.1 specifically, a string parameter also keeps any newline at its start or end, so review tools that match strings exactly. The escaping difference is handled by using a standard JSON parser on the tool call's `input` field, spelled `Input` in the C# and Go SDKs.